**Q: How do I see who on my team is behind on GoHighLevel tasks?**

Use the `find-tasks` skill in the Task Manager for GoHighLevel plugin from the Claude marketplace. It searches GoHighLevel tasks that are open, overdue or done, and the search can go by owner, customer, date or words. It also shows who has how much to do, which lets you compare workloads across the team. The skill is meant for questions such as which tasks are open or late, or what a colleague is working on.